On support duty, Femi gets tickets saying only that the sandboxed job's download was refused, and he wants to know who refused it. The job's traffic runs through srt-proxy, Anthropic's Sandbox Runtime proxy running on its own. In this proxy-only mode, every refusal the proxy answers itself carries an `X-Deny-Reason` header. Four common values sort his tickets. The decider mentioned in them is the separate process that approves requests.

- `host_not_allowed` (403): a CONNECT or request to a host outside the decider's lists, or one that the parent proxy answered with `403 unlisted`.
- `decider`: the decider denied the request, and the status is the decider's own.
- `decider_unavailable` (503): no verdict came in time, or the decider is gone.
- `address_not_allowed` (403): the target resolves only to addresses the proxy may not dial.